**tres-import-contacts**

tres-import-contacts is a skill in the TRES Finance plugin for Claude Code, which is published in the anthropics/claude-plugins-community GitHub repository. It takes a CSV or XLSX file supplied by the user, in which blockchain addresses are mapped to names, and imports those pairs into TRES Finance as contacts. A contact in this sense is an entry in the TRES address book: a label attached to an address.